A self-hosted Claude Managed Agents worker whose sessions never attach memory stores can have memory support turned off. It's the wrong choice for any other worker: with downloading and syncing both disabled, an agent whose session has stores is told about them in its system prompt yet runs without them. To disable the beta memory support on `EnvironmentWorker`, give Go's `MemorySyncInterval` the value `-1`, TypeScript's `memorySyncIntervalMs` the value `null`, or Python's `memory_sync_interval` the value `None`.